Colleagues at a commercial print shop use a small command-line tool to inspect outside tools in Claude Enterprise. They keep copying an identifier from one command's output into another command, and the help text says only "pass the ID".

The Connectors API has two identifiers, so the help text should name the right one per command. Every path starts with `/v1/organizations`:

| Path | Identifier |
| --- | --- |
| `/connectors/{connector_id}` | a connector's `id` |
| `/connectors/{connector_id}/rbac_roles` | a connector's `id` |
| `/connector_requests/{directory_connector_id}` | the request's `directory_connector.id` |
| `/connector_requests/{directory_connector_id}/requesters` | the request's `directory_connector.id` |
| `/connector_request_blocks/{directory_connector_id}` | the block's `directory_connector.id` |

While the Compliance API is on, a Compliance Access Key with `read:compliance_org_data` can read all of them. Each call needs `anthropic-beta: ce-connectors-2026-09-16`. The API is in beta for Claude Enterprise and closed to organizations with HIPAA readiness enabled.